**As I understand it, `evaluated_permission: "allow"` in Claude Managed Agents means the server inspected the call and found it safe. Correct?**

Only sometimes. A top-level `"allow"` on a tool-use event has two possible origins, and the `evaluation` object tells them apart. With `{"type": "always_allow"}`, the call went through because the tool's resolved policy is `always_allow`. With `{"type": "auto", "evaluated_permission": {"type": "allow"}}`, the server evaluated this call under the `auto` policy and determined that it was safe. Only the second shape reports a safety determination.

The call ran in both cases, with one exception. On an `agent.custom_tool_use` event, `"allow"` does not report that anything executed. It means that the call is your application's to run, after which you send back a `user.custom_tool_result` event.